A green/yellow/red reading of account health, paired with the two moves for this week, is what you get back when you hand the job of monitoring accounts to Claude. The color shows the account's health and the two moves cover the current week. Claude Cowork offers this as an example task under the name account tracking.